The `file` and `github_repository` resource types require a cloud environment when attached to a Claude Managed Agents scheduled deployment, the beta feature that starts agent sessions on a cron schedule. Memory stores do not have that restriction: a deployment that targets a self-hosted environment can attach them.